**`$ARGUMENTS` in a Claude Code slash command**

`$ARGUMENTS` is a placeholder used in the Markdown file of a Claude Code slash command. It captures all of the arguments passed to the command as a single string. The command-development skill in Anthropic's plugin-dev plugin illustrates it with this file:

```markdown
---
description: Fix issue by number
argument-hint: [issue-number]
---

Fix issue #$ARGUMENTS following our coding standards and best practices.
```

Invoking `/fix-issue 123` expands the prompt to "Fix issue #123 following our coding standards...", and `/fix-issue 456` produces the same text with 456 in place of 123.